**Q: I expected `inline_agents.enabled` to hold some settings, but the schema shows nothing under it. Am I right that it's empty for both subagents and workflows?**

You are. In the `anthropic_beta_agent` data source of the Anthropic Terraform provider, `inline_agents` appears twice under `multiagent.multiagent_20261001`: once in `subagents.enabled` and once in `workflows.enabled`. In both places it consists of two nested blocks, `disabled` and `enabled`, and neither block has any attributes.

What the attribute conveys is a capability. Under `subagents.enabled`, it says whether the agent can define inline agents, which are not saved, when it spawns session threads. Under `workflows.enabled`, it says whether a workflow run's plan can define such inline agents. The neighboring `predefined_agents` attribute is different, since it lists saved agents, each with an `id` and a `version`.